It is natural to switch the AWS Console to your bucket's region when you want to learn who assumed the IAM roles created for it. For Enterprise Frontier Safeguards, in beta on Claude Platform on AWS, that is not the rule. Wherever you placed the S3 bucket, the `AssumeRole` calls into those roles are reviewed in one fixed region. Open AWS CloudTrail, go to **Event history**, and make sure the selected region is `us-east-2`.